**Which field in the Admin API payload enables IP allowlist enforcement? I've loaded our ranges and now want it live.**

No such field exists. The Claude Admin API's IP allowlist endpoints (beta) read and replace the list of ranges, but they can't turn the allowlist on, and they can't turn it off either. A person who manages the allowlist, such as an admin or owner, has to change that state on the settings page in the Claude Console or claude.ai. You will see an `enforcement` object in API responses, which may be the cause of the confusion: it reports whether the allowlist is currently on or off. Ask your admin or owner to review the ranges you loaded and then switch the allowlist on in settings.